**Q: We run Claude Code on Amazon Bedrock. Where are the spend reports and limits, and how do I break costs down by developer?**

When Claude Code runs through a cloud provider, spend tracking and caps come from that cloud. The arrangement is the same for Amazon Bedrock, Google Cloud's Agent Platform, and Microsoft Foundry. You see spend in your cloud billing console, and you cap it with your cloud's budget controls. Usage on these providers is billed per token to your organization.

For a per-developer breakdown, there are two routes: OpenTelemetry or an LLM gateway. Of the two, OpenTelemetry export is the one that streams per-user token and cost metrics into your own observability stack in near real time.